**Test plan: an error router for a Claude Managed Agents client**

The Python function under test chooses a next step from the HTTP status of a failed call to Claude Managed Agents (beta, `managed-agents-2026-04-01`). The action names are the application's own.

```python
ACTIONS = {
    400: "fix_request",         # invalid_request_error
    401: "fix_key",             # authentication_error
    403: "check_permissions",   # permission_error
    404: "check_resource",      # not_found_error
    409: "reload_state",        # conflict_error
    413: "shrink_body",         # request_too_large
    429: "wait_per_headers",    # rate_limit_error
    500: "report",              # api_error
    529: "retry_with_backoff",  # overloaded_error
}

def route(status: int) -> str:
    return ACTIONS.get(status, "report")
```

The comments give the inner `error.type` that accompanies each status. The tests cover the pairs that are easiest to confuse.

1. **Key failures.** A missing or invalid API key yields 401, and a key without permission for the operation yields 403. Assert that the two routes differ.
2. **Body failures.** A malformed request, or one that omits required parameters, yields 400. A body beyond the maximum allowed size yields 413. Only the second should suggest sending less data.
3. **Retries.** Status 429 means too many requests, and the rate limit headers supply the retry timing. Status 529 means a temporary overload of the service and calls for backoff. Assert that each status gets its own strategy.
4. **Conflicts.** Simulate an agent update that carries a stale `version`. The fixture returns 409 `conflict_error`, because the request disagrees with the resource's current state. Assert `reload_state`.